Lucía, a data analyst at a game studio, wants a table that links each Claude telemetry destination to its workspaces, with a date column. She needs to know which columns she can fill before she designs it.

The Claude API's List Telemetry Destination Workspaces endpoint (`GET /v1/organizations/telemetry_destinations/{destination_id}/workspaces`) supplies the rows. Its example 200 response looks like this:

```json
{
  "data": [
    {
      "created_at": "2019-12-27T18:11:19.117Z",
      "telemetry_destination_id": "telemetry_destination_id",
      "type": "telemetry_destination_workspace",
      "workspace_id": "workspace_id"
    }
  ],
  "next_page": "next_page"
}
```

In this example an entry in `data` has four fields: the timestamp `created_at`, `telemetry_destination_id`, `workspace_id`, and `type` with the value `"telemetry_destination_workspace"`. Lucía uses the two IDs as her linking columns and `created_at` as the date column. Entries arrive newest first, and archived workspaces are included.